# Where failures surface around `.withResponse()` in the Anthropic TypeScript SDK

Developers used to plain HTTP calls may plan to check the status on the raw response. In the Anthropic TypeScript SDK, an error status takes another path. Most methods return an `APIPromise`, on which `.asResponse()` and `.withResponse()` expose the underlying `fetch()` `Response`, and both throw an `APIError` when the Claude API answers with an error status.

```typescript
try {
  const { data: message, response: raw } = await client.messages
    .create({
      max_tokens: 1024,
      messages: [{ role: "user", content: "Hello, Claude" }],
      model: "claude-opus-5-6"
    })
    .withResponse();
  console.log(raw.headers.get("X-My-Header"));
  console.log(message.content);
} catch (err) {
  if (err instanceof Anthropic.APIError) {
    console.log(err.status);
  } else {
    throw err;
  }
}
```

On success, a single call supplies both pieces: `message` is the parsed result and `raw` carries the headers. On an error response, the status and headers are found on the error's `status` and `headers` properties.

A second failure happens before any HTTP traffic. Change `max_tokens` to 21,334 and, provided no `timeout` is set, the SDK's estimate for this non-streaming request passes 10 minutes. It throws an `AnthropicError` and sends nothing. The value 21,333 still passes. `AnthropicError` is the parent class of `APIError`, so the `instanceof` test above doesn't match it and the `else` branch rethrows.

A third kind of failure is only partly visible. When the SDK retries an error response, `'debug'` logging doesn't record that response's body. The same log level also omits the bodies of file uploads and downloads, and of streamed responses except for an event the SDK can't parse.